After a long weekend, a freelance web developer named Oscar reopened an unattended Claude Code job he only half remembered. On his older install, all he saw at first was a `Session is starting` note, which gave him no reminder of what the job had been doing.

Oscar was attaching to a background session. A background session is a full Claude Code conversation that runs without a terminal attached, and attaching enters that conversation, either from its row in agent view (`claude agents`, in research preview) or from the shell:

```bash
claude attach <id>
```

His session's process had stopped and needed to start again. Claude Code v2.1.208 changed what appeared during that wait: attaching to a session whose process had stopped began showing the last screenful of its transcript while the process started, so he could read the latest exchange in the meantime.